**Q: I run engineering programs across several squads, and every on-call handoff looks different. One team tuned /tech-debt in Claude Cowork nicely. Can the others benefit, or does each squad start over?**

The others can use it: a customized Claude Cowork skill can be shared with teammates. `/tech-debt` is the Engineering plugin skill that drafts the sprint retro, and once customized it knows that team's tracker, channels and template, along with what counts as a theme versus a status update. Sharing it means every squad runs the same retro prep, and on-call handoffs read the same way org-wide. Have the team that did the tuning share its version.